Output such as the line below tells a developer that the top-level `system` prompt differed between two consecutive Claude API requests of one conversation:

```text
kind=system_changed; pattern=system_rerendered; sections=system; changed_validated=system.0
```

That difference matters under preserved thinking (Claude Sonnet 5.5 and Claude Mythos 5.2 are among the models), since a replayed `thinking` block is valid only if the conversation before it is unchanged. The line is a verdict, worded in the API's own terms, and it accompanies a `MISMATCH` result from the Python script `prefix_diff.py`. Pairs with no counted difference are reported as `MATCH`.